**Q: Setup issued our MCP tunnel's server certificate, so renewal is handled on all our Docker Compose hosts, correct?**

It is handled on one of them only. For a Claude Enterprise MCP tunnel whose server certificate was issued by setup, the first host (the one you set up first) is the only machine that renews it, about every 60 days. Hosts added later hold a copy of that certificate, and you have to bring them each new one.

If you forget, the copy eventually expires and requests fail. Set an alert on the certificate expiry date of every host individually, since a fresh certificate on the first host says nothing about the copies on the others.